The Common Room contact-actions skill, in Anthropic's knowledge-work-plugins repository, lists the effects that can't be undone, which Claude's approval request must state for the chosen destination:

- A sequence, cadence or flow sends real outreach now and on its schedule.
- A HubSpot workflow runs its own automation and can send emails on its own.
- A Salesloft AI email task queues an email for the rep to review and send.
- A CRM export overwrites fields on existing records.
- Edited RoomieAI messages stay on the contact for later enrollments.
- RoomieAI, which generates messages, writes any message without a saved edit at send time.